An HTTP client that adds its own charset to request headers can break plugin uploads and `validate_archive` calls in the Plugins API for Claude Enterprise organizations. Only UTF-8, ISO-8859-1 or US-ASCII may be named in `Content-Type`, and omitting the charset is also allowed. When a different one is declared, the response is a `400` whose `error.details.error_code` is `unsupported_charset`.